**ZDR through products built on Claude**

The zero data retention (ZDR) option for Claude Fable 5.2, Claude Fable 5.1, and Claude Fable 5 can also be passed along by certain products built on Claude. Such a product may extend the option to its own eligible business customers, under terms agreed with Anthropic. This holds for certain products only, and Anthropic is working to broaden product support over time. ZDR with these models is a limited-time arrangement intended as a transition to Enterprise Frontier Safeguards (EFS).